Mike Chu, co-founder and engineering lead of the visual AI workspace Cove, compared Claude 3.5 Sonnet with other models he had worked with. He said that with many different models, you sometimes reach a point where "no matter how you phrase something, the model just stops listening and feels like it has a mind of its own." In his experience at Cove, Claude 3.5 Sonnet kept listening and followed instructions more reliably.